**Should my Compliance API handler include a branch for consent activities where `organization_id` is null, the way it does for sign-outs?**

That branch would never run. The Activity Feed returns the two consent types, `user_consent_recorded` and `user_consent_revoked`, only when they have an `organization_id`. A consent activity without one is left out of the response, and its recording date makes no difference, so querying an older `created_at` window will not surface it.

Sign-outs behave differently: `user_logged_out` is an account-level activity that a parent organization key returns with a `null` `organization_id`. The consent types are not on the account-level list. Keep null handling for `organization_id` in your general parser, because other types need it.